# What users see when a summary request fails

A session in Claude Desktop on third-party (3P) can shorten a conversation by summarizing it, a step called compacting. If the summary request through the LLM gateway doesn't succeed, Claude Code reports `Prompt is too long · automatic compaction failed: …`. Users of the Claude tab read `Couldn’t compact this conversation to free up space. Try again, or start a new session.` on the resulting card, which is the `Your context window is full` card.